Every evening, Tomasz charts the input tokens of his invoice-checking agent, and every evening the line climbs turn after turn, because each call carries all the earlier tool results. He wants the line to come back down during a run.

SDK-based automatic context compaction changes that shape. With the `compaction_control` parameter in the Anthropic Python SDK (version 0.74.1 or newer), the SDK watches token usage per turn and swaps the history for a summary when a configurable threshold is exceeded. In the Claude Cookbook tutorial of November 24, 2025, usage per turn did not grow linearly: it fell after each of the two compaction events, and the reduction showed on the turn that followed. Tomasz should look for the drop there.

The SDK approach suits older models or a cheaper summarization model. For Opus 4.6, server-side compaction is recommended.